A score of 62% appeared on the first trial of a board-game café's Claude-powered rules explainer, and nobody could say whether the app or the scoring script deserved the blame. The developer had checked the grading function alone, in a notebook.

Two known-outcome inputs settle the question for an eval of a Claude API app. An oracle is the set of reference answers, or an input that must pass, and it should score about 100%. A null is empty output or a constant answer, for example "Roll again" for every question, and it should score about 0%.

Both have to travel the whole path, through the runner that executes cases and then the grader that scores them. Testing the grader in isolation leaves the wiring between the two unchecked. The developer runs both before paying for a full pass.